Olga works on firmware and would rather see a few doubtful warnings than miss a real one. Her automated pull request reviewer hides findings it is less sure about, and she wants to lower that bar.

In the Code Review Plugin from Anthropic's claude-plugins-official repository, each issue gets a confidence score from 0 to 100, and issues below a threshold are filtered out. The default threshold is 80. It is set in a sentence in the command file `commands/code-review.md`:

```markdown
Filter out any issues with a score less than 80.
```

To adjust it, Olga edits that line and replaces `80` with her preferred value, anywhere from 0 to 100. On the plugin's scale, 75 means highly confident, real and important, while 50 means moderately confident, real but minor.